**Custom compaction `instructions` plus thinking blocks: any trade-off before I ship?**

Yes, on certain models. With the Claude Messages API's threshold compaction (beta `compact_20260112` edit, header `compact-2026-01-12`), supplying your own `instructions` makes these models summarize from the visible conversation only:

- Claude Fable 5.2 and Claude Fable 5.1
- Claude Mythos 5.2 and Claude Mythos 5.1
- Claude Opus 5.6 and Claude Opus 5.5
- Claude Sonnet 5.6 and Claude Sonnet 5.5
- Claude Haiku 5.5

Anything that appeared solely in earlier thinking blocks is then absent from the summary. Suppose Claude Haiku 5.5 noted a ruled-out approach while thinking and never mentioned it in a reply: a custom-prompt summary won't carry it. When the summary needs such details, omit `instructions` and stay on the default prompt.